**Q: If I measure tokens on a pilot and multiply up, I've got the full token cost of the modernization, haven't I?**

What you have is an estimate of the cost floor. Anthropic's guide "How to prepare for AI-driven code modernization projects" does recommend that method: measure token usage while completing the modernization on a small part of the codebase, then extrapolate to the rest of the run. A pilot cannot see everything, though, and the guide says to treat whatever it couldn't see as an unknown. Its example is reconciliation on a live codebase, the work that arises when other teams merge changes while the run is in progress. For that reason the guide describes the result as "an estimate for the cost floor for the full modernization."